**Building `send_email` in Three Layers (Anthropic Go SDK, Beta Tool Runner)**

A tool for the beta `BetaToolRunner` can be assembled from the inside out: data, behavior, then limits.

*Layer one is the input type.* `toolrunner.NewBetaToolFromJSONSchema` generates the tool's schema from struct tags. Below, `json:"to"` gives the field its name and `jsonschema:"required"` makes it mandatory.

```go
type SendEmailInput struct {
    To string `json:"to" jsonschema:"required"`
}
```

*Layer two is the handler,* the function that the runner invokes when Claude calls the tool. `approved` and `sendEmail` are the application's own functions.

```go
sendEmailTool, err := toolrunner.NewBetaToolFromJSONSchema("send_email", "Send an email",
    func(ctx context.Context, input SendEmailInput) (anthropic.BetaToolResultBlockParamContentUnion, error) {
        if !approved(input.To) {
            return anthropic.BetaToolResultBlockParamContentUnion{}, fmt.Errorf("denied by the user: %s", input.To)
        }
        if err := sendEmail(input.To); err != nil {
            return anthropic.BetaToolResultBlockParamContentUnion{}, err
        }
        return anthropic.BetaToolResultBlockParamContentUnion{
            OfText: &anthropic.BetaTextBlockParam{Text: "sent to " + input.To},
        }, nil
    },
)
```

The signature yields a content union and an error. A refusal and a delivery failure have the same shape, an empty union paired with a non-nil error, and differ in which error they carry. A successful send fills `OfText` and returns `nil`.

Ordering matters here. The Go runner runs every tool that Claude requests and offers the surrounding loop no veto, which is why `approved` sits on the first line, ahead of `sendEmail`. It must also be safe to call in parallel, since one turn's handlers run concurrently.

*Layer three is the bound.* The gate governs individual calls and says nothing about how long the loop continues. That is the job of `MaxIterations`, which should remain set whenever tools are gated this way.